The technical cofounder of a recipe-sharing startup runs the app on Heroku, while a friend's agency hosts everything on Google's cloud. Both are thinking about moving to Amazon, and they want to know whether one tool covers both starting points.

According to its listing in the Claude plugin marketplace on claude.com, the Migration to AWS plugin "Supports GCP and Heroku migrations." GCP is Google Cloud Platform, and the destination in both cases is Amazon Web Services (AWS). The plugin assesses the current provider's usage, geography and billing data, compares AWS services and pricing, and recommends either migrating or staying. The listing's detailed description of a five-phase workflow (Discover, Clarify, Design, Estimate, Execute) is written for GCP to AWS and starts from Terraform files, so that description applies to the agency's Google Cloud setup.